**Q: We've taught IM for years. Which routines does Claude for Teachers build into a lesson plan once it knows that?**

For lessons marked IM-confirmed, meaning Illustrative Mathematics use was detected, the `k12-lesson-plan-creation` skill lists three discourse routines: Compare and Connect, Stronger and Clearer Each Time, and Think-Pair-Share. For MLRs, the numbered routines it treats as IM terminology, Claude is told to use recommendations from the Learning Commons Knowledge Graph. Otherwise the defaults are MLR 2 (Collect and Display) in the Explore phase, MLR 7 (Compare and Connect) in the Discuss phase, and MLR 8 (Discussion Supports) where discussion needs support. Claude must also name 2–3 SMPs verbatim in Section 1 of the plan, "At a glance", and keep the tone teacher-friendly rather than academic.